Tom sells handmade bicycle wheels and spent a week writing a page titled "How to choose a rim width." He wonders whether AI search can get to that one page, and whether it actually answers the question in its title.

The `aeo-audit` skill in Atlan's "AEO Skills: AI Visibility Audit and Reports" plugin for Claude examines a single page like this. It audits one page of the user's own site and reports whether AI search can reach and read it, whether it answers its question, and what to improve. The skill is meant for requests such as an AEO (answer engine optimization), GEO (generative engine optimization) or AI SEO audit. Tom can ask Claude for an AEO audit of his rim-width page; the scope is that one page, and it must be on his own site.